Three commands and two agents make up the flat Markdown part of the plugin-structure skill's standard example, a Claude Code plugin called `code-quality` (plugin-dev, anthropics/claude-plugins-official). Each command is an individual `.md` file, and `lint.md`, `test.md` and `review.md` are stored in `commands/`. Agents follow the same one-file pattern: `code-reviewer.md` and `test-generator.md` are stored in `agents/`.